**Publish app: one label, two buttons**

**Publish app** labels both of the buttons that an organization with invoiced billing uses to publish a Linked billing app in the Claude Console. The first opens a dialog box, and the second, inside that dialog box, completes the publication. The app is then live, with no review by Anthropic. Invoiced billing means that Anthropic invoices the organization for API usage and it buys no prepaid credits. Set up client authentication first. Claude Platform OAuth is in beta.